**Q: My subagent went to the background and the result has no `content` or `usage`. What does it contain? (TypeScript Agent SDK)**

Background tasks come back as the variant of `AgentOutput` with `status: "async_launched"`, which has its own shape. `content` and `usage` belong to the `"completed"` variant, used for finished tasks. The background variant of the `Agent` tool's result carries four required fields, `agentId`, `description`, `prompt` and `outputFile`, and four optional ones, `isAsync`, `resolvedModel`, `modelsUsed` and `canReadOutputFile`:

```typescript
{
  status: "async_launched";
  isAsync?: true;
  agentId: string;
  description: string;
  resolvedModel?: string;
  modelsUsed?: string[];
  prompt: string;
  outputFile: string;
  canReadOutputFile?: boolean;
}
```

`isAsync` is typed as the literal `true` when it is present.